# Code Review: A New stdio MCP Server Targeting Revision 2026-07-28

**Change under review:** a new Model Context Protocol (MCP) server on the stdio transport. It summarizes documents through the Sampling feature and reports diagnostics through the Logging feature.

**Comment 1: `includeContext` value**

The change contains this field:

```json
{ "includeContext": "allServers" }
```

Please drop it. The values `"thisServer"` and `"allServers"` had been soft-deprecated since protocol version `2025-11-25`, and specification revision 2026-07-28 reclassified both as Deprecated (SEP-2596). They will be removed no later than the Sampling feature itself. There are two accepted fixes, and the first is to leave the field out entirely. The second is this:

```json
{ "includeContext": "none" }
```

**Comment 2: use of Sampling**

The larger issue is that this server is new. Sampling was deprecated in revision 2026-07-28, and although it still works during the deprecation window, new implementations should not add support for it. The migration suggested with that revision was to integrate directly with LLM provider APIs. I recommend having the summarizer call the provider's API and removing the Sampling path.

**Comment 3: diagnostics**

Logging was deprecated in the same revision, so sending diagnostics as `notifications/message` ties new code to a feature that is scheduled for removal. Because this server runs on stdio, it can write to `stderr`:

```python
import sys

print("summary finished", file=sys.stderr)
```

OpenTelemetry was the other suggested replacement for Logging, and either choice resolves this comment.

**Verdict:** changes requested on all three points.